"Which one do I open first?" a new teaching assistant asked Priya, a campus librarian who runs drop-in sessions on digital tools. She hears the question weekly and had been answering from memory, a little differently each time.

Claude Academy's Claude for higher education collection answers it with a group labeled "Start here", which holds three courses. AI Fluency for educators is for faculty, instructional designers, and education leaders working on course design, learning materials, and teaching practice. AI Fluency for students covers learning, career planning, and academic success. Claude 101 teaches everyday use of Claude, beginning with a first conversation. Priya can name these three and let visitors choose by role. The teaching assistant, who has never used Claude, could reasonably begin with Claude 101.